For developer AI, the main experience that Atlassian offers is Rovo CLI. Anthropic's Atlassian case study reports that the model behind it is Claude. This makes the developer tool distinct from Rovo Chat, the in-app assistant that helps customers move work forward inside Jira and Confluence, although Claude has a part in both: it is one of Rovo Chat's models, and it powers Rovo CLI.